Consider an analysis of why customers churned last quarter. A smaller Claude model at high effort finds patterns but misses a mid-quarter pricing change, so the user has to clarify and request a revision. A frontier Claude model at medium effort notices the pricing context and finishes in one pass. Although its tokens are pricier, fewer rounds make it cheaper overall. The measure that captures this is cost per task completed, as opposed to cost per token.